`runner.generate_tool_call_response()` (Python), `runner.generateToolResponse()` (TypeScript) and `BetaToolError` (C#) each give you control over tool failures in the Claude SDK's beta tool runner, which automates the tool-use loop. The two methods return the tool results before the runner sends them to Claude, so you can stop execution early or add custom error handling. C# has no hook for such inspection. Its tool body throws `BetaToolError`, and the runner turns that into a `tool_result` with `is_error: true` and the content you supplied.